`billing_error`, `permission_error` and `request_too_large` are three Claude API error types that are not retryable. `billing_error` comes with HTTP 402 and signals a billing or payment problem. `permission_error` comes with HTTP 403 and means that the operation is not allowed for the credential used. `request_too_large` comes with HTTP 413 and means that the request exceeds size limits. Keep all three out of automatic retry logic.